Letting an agent fix lint, refresh generated docs or respond to @claude mentions in review means granting it write access, and two limits contain that access. First, branch protection turns each change into a PR, so nothing the agent produces can be pushed to main. Second, the job runs in a container with a network policy and short-lived scoped tokens, and by default it carries no production credentials. Anthropic's AI-native SDLC playbook sets these conditions for write steps, which its CI/CD play adds behind the gates that already exist.